A technical lead at a consulting firm keeps a short internal list of add-ons that his SAP developers might use with Claude. For each one he records exactly which tools it brings, so that colleagues know what to expect before they add it.

For the SAP CAP MCP Server, a plugin listed in the Claude marketplace on claude.com, his entry needs two lines. The listing names these tools:

- `search_model`
- `search_docs`

The pair lines up with the plugin's stated purpose. It is described as supporting AI-assisted development of SAP Cloud Application Programming Model (CAP) projects, and as enabling searches of CDS models and of CAP documentation. The lead writes down both names with their underscores and notes that `search_model` and `search_docs` are the only two tools shown on the marketplace page.